Programmatic tool calling on the Claude API saves both context and time. Claude writes code that calls tools inside a code execution container, and that code filters and aggregates large tool outputs or writes them to files. Only the final output enters the context window. Latency drops as well, because the model is not re-sampled between the tool calls inside one code execution.